`web_fetch` and `web_search` need an explicit step after self-hosted Claude Managed Agents leaves 0.14.0 or earlier, because web tools are off by default in later releases. Skip the step of turning web tools on, and agents fail in one of two ways. An agent that names either tool and leaves that tool on can't start sessions. Any other agent loses the tools, and no error reports it.